A theatre's box-office developer has seat-map tools running on a remote server and has been relaying calls to them by hand through application code. The goal is for a Claude agent to use those tools itself.

Claude Managed Agents connects to MCP (Model Context Protocol) servers through a pair of entries in `client.beta.agents.create`. The first, in `mcp_servers`, declares the server and gives it a name. The second, an `mcp_toolset` in `tools`, refers to that server through `mcp_server_name`. The string `"my-tools"` appears in both places and is what ties them together. In Python:

```python
agent = client.beta.agents.create(
    name="MCP Agent",
    model="claude-opus-5-6",
    mcp_servers=[
        {"type": "url", "name": "my-tools", "url": "https://my-mcp-server.example.com/sse"},
    ],
    tools=[
        {"type": "mcp_toolset", "mcp_server_name": "my-tools"},
    ],
)
```

Credentials are left out of this call; a session supplies them from a vault with `vault_ids`.